`pnpm.overrides` is where security floors go in the anthropic-sdk-typescript repository. Its `CLAUDE.md` contributor guide says to scope each one to a major version, in this form:

```
"pkg@N": "^N.x.y"
```

On dependencies more generally, the guide says to use a platform API instead of a new runtime dependency. A package that the SDK imports only for types can be a normal dependency.